**Q:** We tuned a "citation finder" agent with its own prompt, model and MCP server. If it goes into `workflows.predefined_agents` on our lead agent, I assume it gets overwritten with the lead's settings?

**A:** That assumption is wrong. In a Claude Managed Agents (beta) dynamic workflow run, an agent listed in `workflows.predefined_agents` runs with its own configuration. This matches how a roster agent behaves when a coordinator delegates to it: the thread uses that agent's model, system prompt, tools, MCP servers and skills. Your citation finder keeps its tuning. The inheritance you're thinking of applies to the other kind of worker, an agent that the workflow defines, which runs on the session agent's model and gets its system prompt from the workflow.